**Joining, inviting and removing in Zoom Team Chat channels**

Leaving a Zoom Team Chat channel and removing a member from it share one OAuth scope, while joining and inviting have two scopes that differ by a single letter. The Chat Channels table in the Zoom plugin's granular scopes reference (anthropics/knowledge-work-plugins) shows:

```
List members     team_chat:read:list_members
Invite members   team_chat:write:members
Remove or leave  team_chat:delete:member
Batch remove     team_chat:delete:batch_members
Join             team_chat:write:member
```

The first four can take `:admin`; the join scope is listed without it.